Classification work that involves complex business rules and limited training data is the main scenario addressed by one guide in Anthropic's claude-cookbooks repository on GitHub. A developer who wants to learn how to apply Claude to classification tasks, especially under those two conditions, can find that material under `capabilities/classification/`. Its title is "Classification with Claude."